**Q: Users of my support app attach photos partway through a chat. Can Claude cache those pictures, and does a new one mess up what's already cached?**

A: Yes to both, within limits. Claude prompt caching can cache images as content blocks in the `messages.content` array, in user turns, either automatically or when you mark them with `cache_control`. Adding an image anywhere in the prompt invalidates the messages cache, however, and so does removing one. Expect the request that carries a newly attached photo to lose its cached message blocks. The earlier levels are unaffected: cached tool definitions and the cached system prompt both stay valid through an image change.